**Building a lookup from activity status to Security posture response status. What goes in for `control_failed`?**

Nothing: `control_failed` has no paired response status. While an attestation is in effect, the `status` on a Compliance API attestation activity pairs with the endpoint entry's `status` like this (Python):

```python
PAIRS = {
    "completed": {"attested_completed"},
    "accepted_risk": {"attested_accepted_risk", "failed_check_accepted_risk"},
    "control_failed": set(),
}
```

So `completed` has one partner and `accepted_risk` has two. The word "failed" in `failed_check_accepted_risk` is a common trap, but that value belongs with `accepted_risk`. These pairings describe only an attestation that is in effect.